**`zoom` leaves the coordinate space alone**

`zoom` is a tool in the beta computer toolset (`BetaAbstractComputerToolset20260801`, Python and TypeScript SDKs) that takes a `region` and returns an image as a `BetaScreenshotResult`. Returning that image has no effect on how later points are measured. After a `zoom`, a supported model such as `claude-opus-5-6` still sends pixel positions in the full screenshot, so your driver for the computer use tool interprets the next `coordinate` exactly as it did before.